`notifications/cancelled` is the Model Context Protocol (MCP) notification a client uses to cancel its own earlier request, and version 2026-07-28 gives servers one narrow use of it as well. On the stdio transport, the server sends it solely to terminate a `subscriptions/listen` stream, referencing the ID of the `subscriptions/listen` request that opened the stream. Servers MUST NOT use `notifications/cancelled` to cancel any other request.